**Q: I'm on the Zoom Meeting SDK's CDN web version and I'm passing the meeting passcode under a key called `password`, all lowercase. That should be the right name, yes?**

Not on that version. The CDN option is Web Client View, the one that uses `ZoomMtg.*` with callbacks, and there the passcode goes under the key name `passWord`, with a capital W. The Meeting SDK triage intake in the partner-built Zoom plugin for Claude calls this out in its inputs step: when collecting the `passcode` / `password` value from a developer on Web Client View, confirm that they used the `passWord` key name. Check the spelling in your code against that.